**The Enterprise Frontier Safeguards card says "Ineligible" on our Legacy ZDR workspace. How do we convert it?**

*We've run this Claude Platform on AWS workspace for a long time, and I expected to flip it over in place.*

An in-place switch isn't available. The Claude Console marks the **Enterprise Frontier Safeguards** card **Ineligible** for any existing workspace on **Legacy ZDR**. If your organization has a Legacy Zero Data Retention (ZDR) arrangement, create a new workspace and select the card during creation.

Don't move traffic straight away. Leave it on your existing workspaces until you've finished checking the new setup, which includes sending non-sensitive test requests and confirming that the right buckets are in use. Enterprise Frontier Safeguards (EFS) is in beta.